A technical editor, Osei, has spent months refining his style rules and already has the exact wording written down. He wants Claude to use that text as it stands, so being interviewed about his needs would only slow him down.

In the **Add** menu on the plugins page of claude.ai or the Claude desktop app, Osei should pick **Create a plugin** rather than **Create with Claude**. A plugin packages skills, commands, and connectors. **Create a plugin** first shows a form for the plugin's name and what it helps with, then gives him an editor in which he writes those skills, commands, and connectors himself. It is the right choice when you already know what each piece should say. **Create with Claude** is for people who can describe the task but don't want to write skill files.